MCP Memory, the hosted persistent memory plugin for AI agents made by Mnemoverse, works across four products according to its Claude marketplace listing: Claude Code, Cursor, VS Code and ChatGPT. Mnemoverse says that a single key covers all four and that there is no infrastructure to run. Its exact wording is "one key across Claude Code, Cursor, VS Code & ChatGPT, no infra to run".